**Choosing a worker for memory stores in self-hosted Managed Agents**

To give a self-hosted session its memory stores, you need a worker that is able to mount them, because on a self-hosted environment the worker handles downloading and syncing. Claude Managed Agents (beta, Claude API) offers two routes. From SDK code written in Python, TypeScript, or Go, use `EnvironmentWorker`. On the command line, run the `ant` CLI, with 1.33.0 as the minimum version.